Executive assistants at a construction firm use Claude for Outlook, connected through Microsoft Foundry, to tidy crowded inboxes. One of them asks IT whether Claude can keep sorting messages into folders but never throw any away. Until now she has typed that instruction at the start of each request.

The administrator can enforce it with the `mail.delete` slug in `disabled_features`, the Claude for M365 configuration key that turns off individual add-in features. The slug stops Claude from moving mail to Deleted Items or Junk Email, in every permission mode. In any add-in that has the slug, it also blocks the Microsoft 365 connector's tools that delete mail. Archiving and filing are unaffected, so the inbox sorting continues.

Set as the manifest parameter `disabled_features=mail.delete`, it applies org-wide. Returned in a JSON array from a bootstrap endpoint, it can vary per user.